**Keeping the good answers from a long conversation**

Aisha, a computer science student, drags her mouse across Claude's replies and pastes them into a notes file, then scrolls far up whenever she needs an earlier explanation.

The chat panel of the Claude Code VS Code extension has controls for each of these jobs. Commands that start with `/` are typed in the prompt box.

- **One response**: she hovers over it and clicks **Copy response**, or types `/copy` for the latest one.
- **The whole conversation**: `/export` copies it as plain text or saves it to a file.
- **A response to come back to**: she hovers over it and clicks **Bookmark response**. Typing `/bookmarks` and selecting one lets her reread the current session's bookmarks next to the conversation.

Aisha bookmarks the recursion explanation while she studies and runs `/export` at the end to save everything to a file.